During a live run, a garden center's shopping agent used a different tool than the test expected, yet gave the customer the correct answer. The developer is about to edit the test so that it demands the new tool.

The `commerce-evals` skill in the commerce-builder plugin (anthropics/commerce-agents) advises otherwise. When a live run takes a route the case did not expect and the answer was right, the case is widened to the acceptable set and is not re-pinned to the observed route. `calls_one_of` names that set:

```json
"expected": {"calls_one_of": ["...", "..."]}
```

A specific route (`skill_loaded`, one named component, or `never_calls` on a presentation tool) is asserted only where the route is the behavior. The skill's examples are the read that a figure or a term must come from, in any round, and a write that must never happen.